**My customers know me personally, so tone matters. Does the sample reply in the ticket-deflector refund example go out under the owner's name and give the actual refund figure?**

It does both. The draft in the refund-request example for the ticket-deflector skill, part of Anthropic's Small Business plugin, is short and ends with the placeholder [Owner name]. It opens with an apology: "So sorry to hear your cutting board set arrived cracked — that's definitely not okay." It states the exact amount, "a full refund of USD 64.00", and tells the customer the money should be back on the original payment method "within 3–5 business days." It closes by thanking the customer and apologizing again. The names and figures are made-up sample data.